An escape-room venue tests a Claude hint-giver, and the latest round has two problems. Its score may be inflated because a puzzle answer slipped into the prompt, and several attempts never finished. The developer has been pasting both caveats into an email beside the eval report.

Both can appear in the hillclimb report itself. A variant (one version under test) in `state.json`, schema `hillclimb/v2`, has two optional fields that raise WARNING badges. `suspicious` holds a note, and the renderer shows a WARNING badge with a tooltip:

```json
{ "id": "v2", "suspicious": { "note": "Lock code appears in the prompt" } }
```

`errors` produces a badge reading "WARNING N not scored". It stands for failed attempts from `errors.jsonl` plus `status:truncated` rows, and those attempts are never counted in the means.